A host cloud role is a security risk when it's what gives a Docker Compose deployment of self-hosted Claude Managed Agents access to its Files API bucket. The bucket holds the contents of the deployment's files, and code running in a session could take the host's role and use it to reach every one of them. The bucket needs its own credential instead, passed to the server. This warning concerns bucket stores on Docker Compose, and the Files API is in preview on self-hosted servers.